**New to Claude Code here. Do project skills all have to sit at the top of the repository?**

They don't. Any subdirectory can define its own skills, scoped to the stack used there. A skill is a set of procedures for Claude, written in a `SKILL.md` file. Per-directory skills live under a `.claude/skills/` folder inside the directory they serve, so an API package keeps them in `packages/api/.claude/skills/`.

Claude Code loads a skill on demand, when Claude determines that it is relevant. Claude chooses by reading each discovered skill's name and description, and only the chosen skill's full content enters the context. The repository root's `.claude/skills/` is still the place for skills that many directories share, such as PR conventions.